A marketplace for used furniture checks buyer-supplied picture links with a hand-written filter, and the team would like a single switch that stops linked pictures from being fetched at all. Its agents run on a self-hosted Claude Managed Agents server that calls the Claude API.

The switch exists in the Claude Console: an organization admin can turn off images and PDFs by URL. It is useful here because the self-hosted server's own web and MCP settings don't cover images and documents sent by URL.

The admin must change the setting in the organization that the server's Developer API key belongs to. It then applies to every application in that organization, so the team should first find out whether another of its applications loads images or PDFs from links.